**`.region("us-east-1")` on the Bedrock Mantle builder (Rust)**

`.region()` is the setter on `bedrock_mantle::ClientBuilder` that chooses the AWS region for a Bedrock Mantle client in the Claude API Rust SDK. It sits between `from_env()`, which finds the default AWS credentials, and `build()`:

```rust
let client = anthropic::platforms::bedrock_mantle::ClientBuilder::from_env()
    .region("us-east-1")
    .build()?;
```

The project needs the `bedrock` Cargo feature first (`cargo add anthropic --features bedrock`). This client does not cover models that run only on `bedrock-runtime`: Claude Opus 5.6, for example, calls for the `bedrock` module.